**Q: Will we always have to spell out step-by-step instructions in SKILL.md, or does Anthropic see that changing?**

Anthropic suggested on March 3, 2026 that it may change. As models improve, it wrote, the line between "skill" and "specification" may blur. At that time, a SKILL.md file for an Agent Skill was essentially an implementation plan, with detailed instructions telling Claude how to do something. Over time, Anthropic said, a natural-language description of what the skill should do may be enough, with the model figuring out the rest. It called the eval framework released in skill-creator a step in that direction. Evals, which test whether Claude does what an author expects, already describe the "what," and Anthropic said that description may eventually be the skill itself.